**I'm new to Claude Data. Which plans include certified queries and live sharing, do they work on a phone, and do I need to hook anything up first?**

Both features are available in Claude Data on Team and Enterprise plans, and they are offered on web, desktop, and mobile. They need a data connector, such as a warehouse or CRM. For background, certified queries are official queries that your data team has approved and certified so new dashboards can reuse them. Live sharing lets people in your organization who open a dashboard you've shared see results from your connections, even without access to the data source.